You have a choice between starting over and carrying on when Claude sends a call that your tool can't use, for example one with a required parameter absent. Starting over is the best approach during development on the Claude API: add detail to the `description` values in the tool definitions and try the request again. Carrying on keeps the conversation intact, and it works by replying with an error result, which is a `tool_result` block that has `"is_error": true`.